**Seeing every Plugin in an organization**

An administrator who wants one view of the Plugins created under an organization does not need to look at organization marketplaces and members' personal marketplaces separately. A single Claude API request covers Plugins in both, with the most recently created Plugin at the top. That request is a `GET` to `/v1/organizations/plugins`, and Anthropic's API reference names it List Plugins.